Whether a folder supplied to a session's sandbox counts as one skill or as a collection depends on where one file sits, in Claude Managed Agents on Amazon Bedrock. With the file in the folder itself, the whole folder is treated as a single skill. With no such file there, the skills are the direct subfolders that contain it, one skill per subfolder. The file in question is named `SKILL.md`.